**Q: My Claude apps gateway connects to Postgres with `sslmode=require`. That means the database's certificate is being checked, right?**

It isn't. `sslmode=require`, which the Google Cloud deployment guide for the Claude apps gateway uses, encrypts the connection but doesn't verify the database's certificate.

For TLS with verification, make three changes:

1. Set `sslmode=verify-full` in the `store.postgres_url` value, the gateway's Postgres connection setting.
2. In that same value, use a host name that appears in the database's certificate.
3. Add the database's certificate authority (CA) certificate to the file that the `NODE_EXTRA_CA_CERTS` environment variable points to.

With all three in place, the gateway's connection to Postgres is both encrypted and verified.